"When does your financial year end?" is the only locale question left for an owner who has connected a storefront or point-of-sale system but no ledger. Country and currency come from the shop record, through `get-shop-info` on Shopify or `make_api_request` against the merchant record on Square (`country`, `currency`), and are not asked again. The year end needs asking because neither record stores one. Claude follows this path under the `smb-onboard` skill in the Small Business plugin from Anthropic.